Priya builds the Android app for a regional furniture store, and her manager wants customers to reach support staff from inside the app by typing, by video, or by booking a call back. She would like working Kotlin to start from.

The partner-built Zoom plugin for Claude, in the GitHub repository anthropics/knowledge-work-plugins, has such a file in its Contact Center skill: `partner-built/zoom-plugin/skills/contact-center/android/examples/service-patterns.md`, titled "Android Service Patterns". It gives Kotlin code for four Zoom Contact Center patterns: chat, video, scheduled callback and cleanup.

The first three match the three ways her customers would get in touch. Each one obtains a service, initializes it and calls `fetchUI()`. The fourth, cleanup, releases those services in `onDestroy()`. Priya can take the chat, video and callback snippets one at a time and add the cleanup override alongside them.